Two data engineers share a Google Cloud project where a model was just disabled. Aisha's Claude Code session moved to another model, while Lukas got a failed request. He had picked Opus 4.8 with `/model` earlier in that session.

On Google Cloud's Agent Platform (formerly Vertex AI), with no fallback model chain configured, Claude Code lets a rejected request fail in cases such as these:

* The session runs on a pinned model.
* The session is still on the specific Sonnet or Opus version it was started on, for example with `--model`.
* The last `/model` choice in the session was a specific non-default Sonnet or Opus version, which is Lukas's case.
* No model that Claude Code tries is available. In auto mode, it switches only to models that auto mode supports on Agent Platform.

With a chain configured, Claude Code would have switched Lukas to his configured fallback.